A knitting pattern marketplace belongs to a parent company that has a separate Anthropic organization for each of its three brands. Its developer is about to point a Claude workspace at the company's Amazon S3 bucket and assumes that a mix-up between brands can be undone tomorrow.

That assumption is unsafe with customer-owned storage in Enterprise Frontier Safeguards (EFS, in beta), which keeps a workspace's Sealed Safety Data in a bucket in your own cloud account. Treat the tie between bucket and organization as permanent, and check first:

- **Claude Console:** selecting the bucket for a workspace ties it to the organization you're in, so confirm that it's the one whose workspaces will use the bucket.
- **Admin API:** the first attach request that succeeds ties the bucket, its name, its KMS key, and its IAM roles to the organization that your key or token belongs to.